Halfway through a long chat, the shift-planning assistant at a grocery chain learns that a store is closing early for a snowstorm. Its developer wants to give Claude a fresh operator instruction at that exact point in the conversation, and has been faking it by slipping bracketed notes into the manager's own messages. The app runs Claude Sonnet 5 on Amazon Bedrock's `bedrock-runtime` endpoint.

The feature built for this is mid-conversation system messages: system instructions placed partway through a conversation. On `bedrock-runtime` they work through the InvokeModel API, on select models. Claude Sonnet 5 is not one of them. The developer has two ways forward. One is to migrate to a model named in the Amazon Bedrock (`bedrock-runtime`) entry of the feature's availability list. The other is to stay on Claude Sonnet 5 and put the instruction in the top-level `system` field.